**Common `plugin.json` validation errors and fixes**

The plugin-dev manifest reference lists four common validation errors in `plugin.json`, the manifest of a Claude Code plugin, each with a fix.

- Invalid name format: `"My Plugin"` contains spaces; use kebab-case, `"my-plugin"`.
- Absolute path: replace `"/Users/name/commands"` with the relative `"./commands"`.
- Missing `./` prefix: `"hooks/hooks.json"` should be `"./hooks/hooks.json"`.
- Invalid version: `"1.0"` is not semantic versioning; use MAJOR.MINOR.PATCH, `"1.0.0"`.